**Q: Years ago we just carried each dropout's last measurement forward and called it a day. I assume the clinical-trial-protocol skill still defaults to that?**

It does not. That method is LOCF, last observation carried forward, and Anthropic's clinical-trial-protocol skill in the anthropics/life-sciences repository marks it as "Generally NOT recommended unless field standard." The skill notes the assumption built into LOCF: that a participant's outcome does not change after they drop out. The exception is when LOCF is the standard in your field. Otherwise, the skill's other two primary approaches for missing data are MMRM (Mixed Model for Repeated Measures) and multiple imputation, chosen according to endpoint and design.